Once an organization has rolled out Claude Code, several questions follow. What are developers producing with it? Which tool actions do they accept or reject? What does each Claude model cost, by estimate? Management teams may also want exported data for executive dashboards, and sponsors may need metrics to justify the rollout or widen it. Monitoring, analyzing and optimizing adoption in these ways is the job of the Claude Code Analytics Admin API.